**Q: How do I find out whether Claude is actually good at my kind of work? A colleague mentioned "evals."**

Evals, short for evaluations, are systematic ways to test how well Claude performs on the specific types of tasks that matter to you. They are useful because your work is unique: Claude might excel at drafting marketing copy yet need more guidance for technical documentation in your domain. Running simple evals shows you where Claude adds the most value in your workflow, identifies the tasks where you need to supply more context or examples, and builds confidence in Claude's outputs for recurring tasks.